# How to turn Claude off in one Slack channel with the Claude Tag API (Python)

The Claude Tag API, a beta for Claude Enterprise organizations only, changes the settings that govern Claude in Slack. Turning Claude off in a channel takes one lookup and one update.

**1. Provide the key.** Both requests need an Enterprise Admin API key. Put it in `ANTHROPIC_API_KEY` before creating the client.

**2. Look up the channel.** Updates address a channel by an ID that starts with `slch_`. Get it by listing channels with Slack's own workspace ID and channel ID as filters:

```python
import anthropic

client = anthropic.Anthropic()

page = client.beta.organization.claude_tag.slack_channels.list(
    slack_workspace_id="T01ABCD2EFG",
    slack_channel_id="C05HJKL6MNP",
)

for channel in page.data:
    print(channel.id)
```

Store the ID that comes back. An empty list calls for setting up the channel, which gives it an ID. In a Slack Enterprise Grid, search for the channel under the Grid's ID first.

**3. Send only the change.** Pass the `slch_` ID and the one setting:

```python
channel = client.beta.organization.claude_tag.slack_channels.update(
    "slch_011CZkZmRt4vNq8sHbYw2KdX",
    settings={"enabled": False},
)

print(channel.settings.enabled)
```

Claude is now off in that channel, and the other settings keep their values. In the C# and Go SDKs the field is spelled `Enabled`.

**4. Read the response correctly.** The update returns the channel along with the settings stored on it. Values that the channel inherits from its workspace or from the organization's Slack defaults are absent, so the response is not a full picture of the settings in effect.